`sshHostAllowlist`, `sshConfigs`, `sshClientPath`, `sshTransport`, `sshHostSandboxUnavailable`, `remoteFileDownloads`, and `sshHostProgramsPreinstalled` are Claude Desktop managed settings that left beta in v19.28495.1 (2026-12-15). So did five artifact settings: `artifactsEnabled`, `artifactsDesignEnabled`, `artifactsSlidesEnabled`, `artifactsDesignSystemsEnabled`, and `artifactsDesignSystemPlugins`. The release reported unchanged defaults for all twelve settings.